`keptData: true` in the `claude plugin uninstall --json` result tells you that data remained after a Claude Code plugin's only remaining installation was removed. The in-session equivalent is `· data preserved`, which `/plugin` shows if it asked about the data. Data can remain by your choice, such as with `--keep-data`, or for other reasons, such as another plugin using the same folder. Unless you chose to keep the data, both indicators require Claude Code v2.1.281 or later.